**Q: Every quarter I lose two days exporting CRM data and wrestling it into a report. Can Claude actually do the whole thing, or does it just help with the wording?**

It can do the whole thing. In Claude.ai, once your CRM is linked through a connector (an integration that lets Claude read data from one of your tools), Claude pulls live metrics from it, analyzes the trends, and combines what it finds with the business context you supply. The result is a full sales report, produced in minutes, with data visualizations and strategic insights. You don't have to format the data by hand at any stage, because Claude reads the figures straight from the CRM and handles both the analysis and the layout.